Slack's own ID for a channel is not the value that identifies it in the Claude Tag API, a beta for Claude Enterprise organizations only. The API has its own channel ID, which begins with `slch_`. Other objects follow the same pattern. A Slack workspace's ID begins with `slws_`. A Bundle, meaning a named set of access for Claude, has an ID starting with `capp_`, and each attachment of a Bundle, called a Bundle target, has one starting with `btgt_`.